**Q: I ran `/legal-clinic:draft` and got an outline, a checklist and a request to write the sections myself. Is that the normal default?**

It is. You are seeing the `guide` posture, the default value of the `pedagogy_posture` setting that controls how much the draft skill in Anthropic's legal-clinic plugin (claude-for-legal repository) writes for a student.

Under `guide`, Claude is told to produce the structure and the checklist and then ask you to draft each section. Once you have written something, it gives feedback on register, reading level, required elements and what you missed. The skill lets Claude offer to fill in a section only after you have tried it once yourself.